Reaching a private server through a tunnel is not the same as being logged in to it. With MCP tunnels, a research preview feature of Claude Platform, requests are delivered to the upstream MCP server, but the tunnel performs no authentication to that server. If an internal wiki server expects a bearer token or OAuth, a Claude Managed Agents session needs a credential for that server. Store it in a vault from the Claude Console's Create session dialog box by clicking **Connect** on that server's card.